# Requests to file with other teams before a Claude Enterprise MCP tunnel install

An engineer who plans to deploy the MCP tunnel stack on Kubernetes depends on several other people. The engineer works in bash or zsh with Helm, Argo CD, `kubectl apply`, or Kustomize (a Linux host takes Docker Compose instead). These are the requests that such an engineer would send.

**To the cluster team.** Please reserve capacity for three pods, each requesting 1 CPU and 1 GiB of memory. Only two run normally, and the third appears during a rollout. The deployment also calls for `kubectl`, Helm 3.19 or later, cosign 3 or later, and OpenSSL 3.

**To the network team.** The firewall has to allow DNS, plus outbound connections on TCP 443 to the hostnames that the tunnel requires. If our network has a forward proxy, tell me now, because the forward proxy setup comes before the install. Please also send the egress address of the deployment, or of its forward proxy.

**To an Owner or Primary Owner.** If our organization has an IP allowlist, that egress address must be added to it, and an Owner makes the change. The steps in claude.ai are also yours.

**To each MCP server's maintainers.** Confirm three things about your server before it goes behind the tunnel: it uses the Streamable HTTP transport, it requires OAuth, and it fits the limits for MCP servers. All three are mandatory for servers used through a Claude Enterprise MCP tunnel.